To clear a security warning about older servers from the top of Claude Desktop, in Claude for Government or Claude Desktop on third-party (3P), close any open **Details** window with **Done** and then use the **X** on the notice itself. Seeing it again later is possible, and an app update is one event that can bring it back. The notice in question is the one worded "Claude may stop connecting to some older servers".